A backend developer has been heads-down on a release and suspects that Anthropic's coding tool, Claude Code, has gained features she hasn't noticed. She has little spare time and wants one short overview that covers the recent additions and how to begin using them.

The session "What's new in Claude Code" at Code w/ Claude 2026 matches that need. Its description reads: "A twenty-minute summary of what's new in Claude Code: what shipped, why we built it, and how to get started." That covers three things in twenty minutes: the features that were released, Anthropic's reasons for building them, and the first steps for trying them.

The session page is at https://claude.com/code-with-claude/session/tyo-whats-new-in-claude-code, listed under the title "What's new in Claude Code" as a Code w/ Claude 2026 session.